**What DNS name belongs in the tunnel server cert's SAN?**

*Filling out a certificate request for our MCP tunnel proxy. Routes are `wiki` and `tickets`. Do I list the internal server hostnames?*

Use the tunnel-facing names. For MCP tunnels on Claude Platform (research preview), the server certificate's Subject Alternative Name (SAN) must include a DNS name matching `<route>.<tunnel-domain>`, where the tunnel domain is the base domain assigned to your tunnel. For your routes, that means names matching:

```
wiki.<tunnel-domain>
tickets.<tunnel-domain>
```

A single wildcard entry, `*.<tunnel-domain>`, covers all routes with one certificate. The setup component takes that approach, generating a server certificate with a wildcard SAN, so this choice arises only when you issue certificates from your own PKI.